Async tools are the exception to tool support in Claude's Message Batches API, the endpoint that processes Messages API requests asynchronously. A batch request may use tools, vision, caching and most other Messages API features. It may not use the async tool features, which are the wait tool and the `status` field on a `tool_result`.